Out-of-memory kills hit a genealogy-report builder's background process at random moments. After one, the restarted process resent a customer's refresh token minutes later, and the customer showed as **Unlinked**. In Linked billing (Claude Platform OAuth, beta), a refresh token that was already replaced ends the connection if it arrives after 30 seconds. Anthropic's Python refresh sample prevents this by writing a hold to the secret store before any network call:

```python
from dataclasses import replace

held = replace(tokens, on_hold=True, hold_reason="lost")
save_tokens(connection_id, held)
```

Here `tokens` is the stored `ConnectionTokens` record and `save_tokens` is the developer's own write function. A process that dies mid-refresh leaves the hold behind, and later calls refuse to send. Since `dataclasses.replace` returns a copy, `tokens` itself stays unchanged. When the request never connected, or was refused with the token kept, `save_tokens(connection_id, tokens)` writes the original back and lifts the hold.